`Socket is closed` in Claude Code means that the connection delivering a streaming response was shut while the response was still coming in. Most often, a corporate proxy on Windows has dropped an established tunnel partway through the response. What Claude Code does next depends on how much of the response had arrived: it retries the request, keeps what Claude had produced, or ends the turn.